**Q: Am I right that the 8D is often a contract requirement rather than just a plant's preference, and that's why Claude for Manufacturing drafts it?**

You have it right. According to the reference for the plugin's root-cause-capa skill, many customers, especially in automotive and aerospace, contractually require the 8D format. The 8D is a report in eight disciplines, running from D1 (Team) to D8 (Close and recognize). The reference says this requirement is precisely why the 8D is a good drafting target: "it is a fixed shape." The eight disciplines are set in advance, so the skill can specify what each one is drafted from.